Something is missing from a fitness-coaching app's saved conversation. A twelve-week plan was refused by claude-haiku-5-5, the backup model wrote part of it and paused, and the message thread shows none of the backup model's text.

The app's Claude API requests combine a message thread, server-side fallback (a fallback model steps in after a refusal) and Resumable Messages (beta, header `resumption-2026-10-08`). With this setup, a message thread does not store a response from the fallback model, so the app has to keep that content itself.

To finish the plan, the app resumes the paused response with that response's token and sends the full conversation. It keeps `model` and `fallbacks` the same, and the fallback model that paused continues the turn. Every complete block goes back as it was received, and later requests keep the beta header.